Running a real-time web search and pulling the content out of a given web address are two separate jobs, and one connector in the Claude marketplace claims to handle both. Its listing on claude.com says that it gives "real-time web searches" and that content can be extracted from any URL. The connector making this claim is Exa, referred to in its description as Exa MCP.